**From fan-out to hand-back: the closing sequence of `/tabular-review`**

The `/tabular-review` skill, part of the corporate-legal plugin in the anthropics/claude-for-legal repository, sends one sub-agent to each document (the fan-out, Step 3) and assembles the rows into a table. The remaining stages run in this order.

**Step 4, Normalize.** Claude goes through the full table column by column. According to the skill, this catches the failure mode shared by every tabular review tool: one clause read inconsistently from document to document. Part of the pass is a spot-check of `verbatim` columns and of the companion quotes on all other columns. For a random sample of at least 3–5 rows per column, or 10% of rows if that is larger, Claude re-opens the document at the cited `location` and compares the stored `quote` character for character.

**Step 5, Output.** Markdown is always written for in-session review. CSV is always written too, as a values file plus `_sources.csv` for quotes and locations, so the main file stays clean and the evidence trail complete. The third format is Excel (`.xlsx`) or Google Sheets, and Claude asks which one the user works in.

**Step 6, Summary.** A one-screen readout gives the document count, column count and rows completed; the per-column counts of `not_present`, `unclear` and `needs_review`, which make up the verification workload; any columns where normalization flagged more than 10% of rows; and the file locations. It reminds the user that every cell is a lead, not a finding, and needs verification before it informs a rep, a schedule or a memo.

**Close.** A next-steps decision tree, customized to what was produced, ends the run, and the lawyer picks. Its five default branches (draft the X, escalate, get more facts, watch and wait, something else) are a starting point, not a lock-in.